**An unattended job stuck waiting on a usage limit**

Noor runs Claude Code overnight on a build machine with nobody watching. One morning she finds the job still open: it hit a usage limit that would not reset for a long time and simply waited. She had been thinking of wrapping it in a script that kills the process.

Her job uses unattended retry mode, the mode controlled by `CLAUDE_CODE_RETRY_WATCHDOG`. Claude Code 2.1.301 (October 15, 2026) added a companion environment variable:

```
CLAUDE_CODE_RETRY_WATCHDOG_MAX_USAGE_LIMIT_WAIT_MS
```

With it set, unattended retry mode ends a request at a usage limit that resets too far away, instead of waiting for the reset. Noor sets it in the same environment as `CLAUDE_CODE_RETRY_WATCHDOG`, since it governs how that mode behaves, and she needs version 2.1.301 or later.